**When to use an `environment_variable` credential**

The `environment_variable` vault credential in Claude Managed Agents suits any service that authenticates through an environment variable. Typical clients are CLIs, SDKs, and direct `curl` calls made from the `bash` tool. One condition applies: the client must send the secret verbatim in the request. The sandbox holds only a placeholder, which is replaced by the real value as the request exits. Substitution covers headers and body only, never the URL path, and self-hosted sandboxes do not yet support this type.